**Annotated file: `values.yaml` for a fresh MCP tunnel that egresses through a forward proxy (Claude Enterprise, Helm)**

The values below send a new tunnel stack's connections to Anthropic through the network's HTTP forward proxy at `proxy.example.corp:3128`. The numbered comments match the notes.

```yaml
setup:
  extraEnv:   # 1
    - {name: HTTPS_PROXY, value: "http://proxy.example.corp:3128"}   # 2
tunnel:       # 3
  client:
    extraEnv:
      - {name: HTTPS_PROXY, value: "http://proxy.example.corp:3128"}
networkPolicy:   # 4
  egress:
    enabled: true
    anthropic: {port: 3128, cidrs: [10.20.0.15/32]}   # 5
    mcpServers:   # 6
      - {labels: {app: docs-mcp}, namespace: docs, port: 8080}
      - {cidr: 10.0.12.7/32, port: 9000}
```

1. The variable appears twice, once for the setup component and once for the tunnel client.
2. The address holds no user name or password. Both the pod spec and the Helm history would store them. If the proxy insists on credentials, the better fix is a proxy rule that lets the stack through without any.
3. These values are merged into the file. When a key such as `tunnel` is already present, add to it rather than writing it again.
4. The whole block is omitted unless the chart's egress policy is in use.
5. On a new install, `port` and `cidrs` describe the forward proxy. A stack that is already running keeps `anthropic` unchanged until a second egress policy change and lists the proxy's `cidr` and `port` under `mcpServers` instead.
6. Every MCP server of yours is listed, either by labels, namespace and port, or by `cidr` and port. Servers in the release's own namespace count too, since the default rule that allows pods there stops applying at the first entry.

When similar values go onto a running stack under Argo CD, automated sync stays off until the result is verified.